**Worked Example: Planning a Four-Platform Video App With the Zoom Plugin**

Suppose a team is building a Zoom Video SDK app for Android, iOS, macOS, and Unity, and it turns to the "Native Video SDK Multi-Platform Delivery" guide in the Zoom plugin for Claude.

*Which skills does the team chain?* Six of them. For its four targets it uses `zoom-video-sdk-android`, `zoom-video-sdk-ios`, `zoom-video-sdk-macos`, and `zoom-video-sdk-unity`. Alongside these, the guide lists `zoom-video-sdk` and `zoom-oauth`.

*How should sessions behave?* The guide recommends a consistent session state machine, the ordered states a session moves through, on every platform. The Android, iOS, macOS, and Unity builds therefore all follow init -> join -> media -> leave.

*What could go wrong?* During planning, the team writes down the four failure modes that the guide says to prepare for ahead of time and turns each into a question:

- Wrapper/native feature mismatch: do wrapper features match the native ones? The guide flags Unity especially here.
- Event naming drift across SDK versions: have event names changed between the versions in use?
- Token claim changes that break only one platform: would a changed claim fail on a single build?
- Permission or regression differences per OS release: does a given operating system release behave differently?

At this point the team's plan holds six skills, one four-state session sequence shared by all builds, and four anticipated failure modes.